To have Anthropic's orchestration mode example (Claude API, Python SDK, `claude-opus-5-6`) work on a particular project, launch it from that project's directory. Its local bash tool runs commands in the launch directory:

```python
WORK_DIR = os.getcwd()
```

One exception exists. If the `DOC_TEST_MODE` environment variable is set, bash gets a small temporary fixture directory instead, which is deleted when the program exits. That variable serves an automated test harness and should stay unset for real runs. In both cases the chosen path lives in `WORK_DIR`, which is passed as `cwd` to `subprocess.run`.